**Can Anthropic bill us for the Claude usage inside Mintlify?**

Yes, under one condition. Mintlify, the documentation platform whose assistant and agent are powered by Claude, supports linked billing, which is in beta. To use it, your Claude Platform organization must be billed directly by Anthropic. If it is, you can link that organization in Mintlify, and Anthropic then bills you for the Claude usage that takes place in Mintlify. Any subscription that Mintlify itself charges is billed separately.